As a conversation grows, its input can pass the context window of the model being called on the Claude API. The response in that situation does not use status 413, which belongs to oversized request bodies and image data, so a handler written only for `request_too_large` will not catch it. Context overflow is reported with status 400, type `invalid_request_error`, and the message `prompt is too long`.